`system_message_supported` is the model entry setting to look at before turning on `system.message` events for a model newer than a self-hosted Claude Managed Agents server's release. Those events are off by default for such a model. The default holds whichever `inference.provider` value the server uses: `anthropic`, `bedrock`, `vertex`, `foundry` or `gateway`. Restart your servers if you change a setting.